The review checklist in the board-minutes skill of Anthropic's corporate-legal plugin asks two questions that can lead to additions to the record. One asks whether any executive sessions were held, and if so a separate executive session note is added. The other asks whether any conflicts of interest were disclosed, in which case a director's recusal is noted if applicable. The two lines are:

```
□ Any executive sessions held? (Add separate executive session note if so)
□ Any conflicts of interest disclosed? (Director recusal to note if applicable)
```